**Debugging question: when a Skill fires, does the platform rewrite my system prompt to insert the instructions? I can't find them there.**

They aren't placed there. The files of an Agent Skill enter Claude's context as tool results inside the conversation. Claude issues a Bash call:

```bash
cat /mnt/skills/pdf/SKILL.md
```

The tool result's `stdout` then carries the contents of `SKILL.md`. When those instructions reference another file that the task needs, Claude fetches it with a separate Bash call, and a second result returns its contents:

```bash
cat /mnt/skills/pdf/forms.md
```

Look in the tool results that follow the user's message. What the system prompt holds is a short snippet per Skill, made of its name and description.